`Foundry\Client::fromEnvironment` builds the Anthropic PHP SDK's client for Claude on Microsoft Foundry. It is used because the constructor of `Anthropic\Foundry\Client` is private. The call requires either `baseUrl` or `resource`, and it reads the key from the `ANTHROPIC_FOUNDRY_API_KEY` environment variable.

```php
use Anthropic\Foundry;

$client = Foundry\Client::fromEnvironment(
    baseUrl: 'https://<resource>.services.ai.azure.com/anthropic/v1',
);
```